# The RBACGroup object in the Claude API

When a Claude Enterprise organization creates a role-based access control group through the Claude API's Create RBAC Group endpoint (`POST /v1/organizations/rbac_groups`), the response is an `RBACGroup` object. It has seven fields, which fall into four kinds.

Three fields identify the group. `type` names the object type and holds `"rbac_group"` for every RBAC Group. `id` is the group's ID, and `name` is the label it was given.

Two fields record time. `created_at` gives the moment the group came into existence, and `updated_at` gives the moment of its most recent update. Both are date-time strings in RFC 3339 format, such as `"2024-10-30T23:58:27.427722Z"`.

One field records origin. `source_type` has two possible values. The value `"scim"` marks a group that the identity provider provisioned. The value `"direct"` marks a group that was created directly, for instance in the organization's admin settings or through the API.

The last field, `role_ids`, holds the IDs of the RBAC Roles attached to the group. The RBAC Groups API exposes this list for reading only. Attaching roles to a group is done in the admin settings, so a program that calls this API can see which roles a group carries but cannot assign them. The field can also be `null`, which signals that role data was unavailable for the moment rather than that the group has no roles.

The RBAC Groups API, and therefore this object, is limited to Claude Enterprise organizations.